**Note to a new teammate: why our agent org chart has no middle managers (Claude Managed Agents, beta)**

You proposed an engineering director agent that delegates to a QA lead agent, which in turn delegates to a reviewer and a test writer. Claude Managed Agents will not save that design. Delegation in a multiagent session stops after one level. Your QA lead would need its own `multiagent` block, and listing such an agent in the director's roster makes `agents.create()` or `agents.update()` fail with a validation error. It makes no difference whether the QA lead uses `multiagent_20261001` or the older `coordinator` type. The platform enforces the rule, so you get an error and never a quietly flattened tree.

The workable shape has one coordinator (the agent that delegates) with the reviewer and the test writer directly in its roster, `subagents.predefined_agents`. Neither worker has `multiagent` set.

You will not write routing code for this. The coordinator's thread receives two delegation tools: `list_agents` lets it look at the roster, and `send_to_agent` lets it give a member a task or send it a message.

The judgment you wanted from the QA lead goes into the coordinator's `system` prompt. Ours reads:

> You coordinate engineering work. Delegate code review to the reviewer and test writing to the test agent. For a change across many files, start a workflow run that reviews them in parallel.

Notice that the prompt covers two decisions: who receives each kind of task, and when to start a dynamic workflow run, which suits work with many pieces. The older `coordinator` type cannot start workflow runs, and it is the only type Amazon Bedrock accepts, so the last sentence applies to `multiagent_20261001` agents.